`permissions.allow` and `permissions.deny` are the keys in Claude Code managed settings (organization policy that outranks local developer configuration) that hold permission rules for specific tools and commands. These arrays merge in entries from lower-precedence settings, so developers can extend the managed lists but can't remove from them. Two more keys provide permission lockdown: `allowManagedPermissionRulesOnly` limits which permission rules from developers' settings apply, and `permissions.disableBypassPermissionsMode` disables the `--dangerously-skip-permissions` flag.